# How to turn on file checks (beta) in Inference hooks

Inference hooks let a Claude Enterprise organization's AI security server allow or deny content before Claude processes it. File checks extend this to uploads by sending a file frame, a verdict request about one file.

1. **Write file frame rules first.** The protocol tells a server to allow frame types it doesn't recognize, so an unmodified server normally answers `allow` to file frames. Every file then passes, whatever **Failure handling** says.

2. **Answer prompts as well.** Even a files-only server needs a prompt verdict. **Test connection** sends just a test prompt, and after the circuit breaker trips, the recovery checks send just a prompt. When those go unanswered, the breaker remains tripped until you turn **Enforce verdicts** back on.

3. **Pick a trial method.** Note your current **Mode**. In shadow mode the server returns verdicts but a deny blocks nothing. It has no files-only variant, so prompts and tool calls stop being blocked too. To keep blocking those, stay in your mode, return `allow` for every file frame, and log the verdict you would have given. With this approach, failed file frames count toward the circuit breaker, and a trip stops prompt checks as well.

4. **Turn on Check files** and confirm, with **Enforce verdicts** on.

5. **Enforce.** When the server's records look right, restore the noted mode or begin returning real verdicts.

6. **Verify.** Wait about a minute, then upload a file your rules deny in a claude.ai chat. Avoid plain text and code files, which might get no file check. Confirm that the file is refused and that the server recorded the deny. If it passes, inspect **Recent errors**, your rules, **Enforce verdicts**, **Mode**, **Requests inspected (%)**, and **Who is inspected**.